Some patients qualify for life-saving treatments yet would go undetected without a way to find them. Identifying those patients is the use of Claude described in one case study that Anthropic features on its healthcare solutions page, alongside studies of Banner Health, Elation Health and Carta Healthcare. According to Anthropic's summary, the company applying Claude to this task is Qualified Health.